**How `/goal` is built**

`/goal` in Claude Code wraps a prompt-based Stop hook that is scoped to the current session. A Stop hook fires after each turn, and a prompt-based one uses a model for its check. Whenever Claude finishes a turn, Claude Code passes your completion condition and the conversation so far to your configured small fast model. That model answers with one verdict out of three (not yet met, met, or impossible) and a short reason for it.